**Q: Since we're all on one company Claude account, my coworkers can scroll through my chats, can't they?**

They can't. On Claude Team and Enterprise plans, each person's chats are private by default. Another staff member sees one of your conversations only if you share it with them, and being in the same organization doesn't expose your history to colleagues.

Owners and Admins can't browse conversations in the app either. A few routes do reach content, though, and your organization decides who holds them. On both plans, for instance, the Primary Owner (the single role with all Owner abilities plus export) can run an organization-wide data export of all conversations.